**Q: I want everyone in my company to have a Claude skill I wrote. Should I just share it with all of them?**

Publish it instead. Claude's Team and Enterprise plans offer two separate ways to distribute a skill you created, and they differ in audience and control.

Sharing gives the skill to specific people or groups, and you keep control of it. It works in both chat and Cowork. Publishing submits the skill to your organization's library so that anyone in the organization can install it, and it hands the skill over to the organization.

For a few chosen colleagues, share. For availability across the entire organization, publishing is the intended route.